Suppose an engineer plans to run multi-turn conversations with Claude from AWS and wants to know which offerings qualify. Three do, and they appear as distinct entries: Claude Platform on AWS is one, Amazon Bedrock is another, and Amazon Bedrock (bedrock-runtime) is the third. No model is left out of the stated scope on any of them, since each carries an all-models "Available" status. The interface that the engineer would be calling is the Messages API.